**Q: I parse the text of ListAgents and guess at SendMessage inputs by hand. Anything structured yet? Timestamps on notifications would help too.**

Version 0.3.292 of the TypeScript Claude Agent SDK addressed all three tools:

- **`ListAgents`**: its `tool_use_result` gained typed `sections` and `notes`, so hosts can list agents without parsing its text.
- **SendMessage**: `tool_use` inputs on assistant messages gained `recipient_kind`, and their top-level `approve` became always a boolean, so hosts no longer infer them from the raw input.
- **`ReadNotifications`**: the output gained two optional fields. `read_at` is when the tool read the session's queued notifications, and `arrived_at`, on each notification, is when it reached the session.